**Q: I assumed the Claude docs just expect you to know all the language model jargon already, so I've been searching elsewhere for definitions. Is that really my only option?**

No, the Claude Platform documentation has its own Glossary, at https://platform.claude.com/docs/en/about-claude/glossary. It covers key terms and concepts for working with Claude and language models, so its scope includes language models generally as well as Claude itself.

Check the Glossary first when an unfamiliar term stops you. If you find that you need instruction beyond terms and concepts, Anthropic's Courses at https://academy.claude.com/courses give step-by-step lessons on building with Claude.